**Q: I'd guess the README gets written last when Claude builds a Cowork plugin, after the manifest and components. Is that the order?**

Correct. Phase 4 (Implementation) of Anthropic's create-cowork-plugin skill sets four steps in order. Claude first creates the plugin directory structure. Second comes the `plugin.json` manifest. Third, Claude creates each component, such as skills, agents, hooks or MCP configs, following the exact formats found in the skill's `references/component-schemas.md` file. The fourth and final step is a `README.md` documenting the plugin. The stated goal of the phase is to create all plugin files following best practices.